**How many candidate hashes does an event need?**

An Access Transparency event served without `user_profile_id` yields two candidate log entries: identical JSON, preceded by `0x01` in one and `0x02` in the other. With that field present as a string, only `0x02` remains, because `0x01` lacks the field. A match between the inclusion proof and any candidate's leaf hash is enough to verify the event. Both cases follow from the rebuild rule of the beta transparency log in the Claude Compliance API: try exactly those leaf versions (field schemas) that contain all of the event's string-valued optional fields, which means all versions when there are none.